Kenji's operations agent runs shell commands, and he wrote a callback that swaps certain commands for tidier versions. The callback clearly runs, yet the agent keeps executing the original command. His return value has the new input sitting at the outermost level of the object.

In the Claude Agent SDK, a `PreToolUse` hook, which runs before a tool call, changes the tool's input by returning `updatedInput`. That field is applied only when it sits inside `hookSpecificOutput`, not at the top level of the returned object. `hookSpecificOutput` must also contain `hookEventName`, which identifies the hook type that the output is for. The TypeScript pattern is:

```typescript
return {
  hookSpecificOutput: {
    hookEventName: "PreToolUse",
    permissionDecision: "allow",
    updatedInput: { command: "new command" }
  }
};
```

Kenji moves `updatedInput` one level down and adds `hookEventName: "PreToolUse"`. The `"allow"` decision auto-approves the rewritten command.